Claude Cowork customization usually follows a set order. Most people begin with connectors, which link Claude to their work systems, and Instructions, which are standing rules for how Claude should work. After running the same task a few times, they write a skill, an instruction file that makes the task repeatable. They share that skill once a teammate asks how to set theirs up the same way.